A task lost by the single-loop version of the made-up Tamberwick Home support agent calls for reading the trace of that task before any conclusion is reached. The comparison between the `baseline` run and the `single` run is still taken as the result, whatever it prints. This guidance comes from `RUNBOOK.md` in the support-desk example of the anthropics/single-agent-loop-kit GitHub repository, which locates the relevant traces in `.claude/hillclimb/support-desk/single/traces/`.